Where should a rule go in a shopping or merchant agent built on anthropics/commerce-agents? A rule that matters while one tool call's arguments are being filled in goes in that tool's description, not the prompt. A rule needed on most turns, such as tool order or trust rules, goes in the static prompt, not an on-demand skill. Both misplacements appear together as "a most-turns rule in a skill, or a one-tool rule in the prompt" on the "Do not" list of commerce-architecture, a skill of the commerce-builder plugin.